**Questions and answers: memories and skills in the Notion connector**

*What is the Notion connector?*
It is a connector in the Claude marketplace that joins a Notion workspace to Claude in order to search, update, and power workflows across tools. Its listing says that a connected agent draws on the same context as the team and other agents, and that it can search the workspace, create and update pages, and save work back to Notion.

*What does "share one brain across agents" mean?*
The phrase names one of the key features in the connector's listing. A user stores memories and skills in Notion, and the stated aim is that the user's agents then follow their preferences and ways of working.

*Which tools deal with skills?*
Five of them do. Two refer to enabled skills: `notion-get-enabled-skills` and `notion-update-enabled-skills`. One, `notion-convert-page-to-skill`, is named for turning a page into a skill. The remaining pair is `notion-upload-skill` and `notion-download-skill`.

*Is there a tool for memory?*
The tool list includes `notion-memory-search`. It is a separate entry from the general `notion-search` tool and from `notion-fetch`.

*How large is the whole tool set?*
The connector lists 24 tools in total, so the five skill tools make up a little over a fifth of them. All 24 names start with `notion-`.